Access Transparency stands on its own without customer-managed encryption keys (CMEK), yet the two features connect in two ways. Attaching a key can turn on Access Transparency, which records human access to covered content by Anthropic personnel. And for CMEK organizations, safety preservation of content outside the customer's key emits a separate `cmek_preserve` event on the same Compliance API Activity Feed. This request filters for those events:

```bash
curl --fail-with-body -sS -G \
  "https://api.anthropic.com/v1/compliance/activities" \
  --data-urlencode "activity_types[]=cmek_preserve" \
  --data-urlencode "limit=50" \
  -H "x-api-key: $ANTHROPIC_COMPLIANCE_ACCESS_KEY" \
  -H "anthropic-version: 2026-10-21"
```